**Where do I upload my tool's source code so Claude can use it via the Claude API?**

Nowhere. The implementation of a user-defined tool stays in your application and is never sent to Claude. Claude receives only two things: the schema you provided and the result you returned.

The exchange works through content blocks. When Claude calls your tool, the API response contains a `tool_use` block holding the tool name and a JSON object of arguments. Your application extracts those arguments and runs the operation itself, whether that is a database query, an HTTP call or a file write. The output then goes back to Claude inside a `tool_result` block on the next request.